**Can Claude actually run a forecast for me, or just talk about one?**

I do FP&A and keep hearing that Claude handles scenario planning. What does that look like from start to finish?

Claude Academy has a forecast scenarios use case that covers the full cycle. Claude takes the latest actuals and loads them into your financial driver model, then extends that model through the next four quarters. It runs three cases: base, upside and downside. For each case, it lists the assumptions it changed and the size of each change. The last deliverable is a one-page memo in plain English that explains what drives the gap between the scenarios, written for a leadership review. You end up with an extended model, three scenarios, an assumptions log and the memo.